**Is compaction on demand usable from the Converse API on Bedrock?**

*Asked by a developer with long-running chats:* I want Claude to summarize a conversation when I ask, so I can carry on from the summary. We use Converse on Amazon Bedrock. Will that work?

**Answer:** The feature is compaction on demand, and Converse is the wrong API for it. On Amazon Bedrock's `bedrock-runtime` endpoint you have to call it through the InvokeModel API. It's in beta there, under the beta name `compact-2026-09-04`, and it runs only on supported Claude models. Before you move these calls over to InvokeModel, check that your model appears under Amazon Bedrock (`bedrock-runtime`) in the Availability information for compaction on demand.